A solutions consultant wants to see what sample data drives a shop demo before he edits any of it for a client meeting. The ACME retail example in Anthropic's anthropics/commerce-agents repository keeps its fixtures in `data/`.

Five files feed the storefront: `catalog.json`, `users.json`, `orders.json`, `policies.json` and `memory-seed.json`. Four feed the merchant portal: `merchant_metrics.json`, `merchant_inventory.json`, `merchant_campaigns.json` and `merchant_messages.json`.

He should know how products with options are stored. Four have them: a mattress by size, a pillowcase set by size and color, a tinted moisturizer by shade, and a weighted blanket by weight. The catalog authors their variants compactly, and the shared `demo_common` code derives the rest. `docs/backends.md` describes how that works, which makes it the document to read before touching those four entries.